**Q: The export zip from Claude Desktop is encrypted, isn't it? I was going to pass mine to a teammate so they could import my skills.**

It isn't encrypted. In Claude Desktop on third-party (3P), the zip file that you export to move your data copies its contents as they are. That covers sessions, project files, designs, slide decks, memory, scheduled tasks, skills, plugins, and the arguments of local MCP servers. Any passwords or API keys written in them are copied too.

Users should import only their own exports, so your teammate shouldn't import yours. Keep the file private, and delete every copy when you no longer need it. Administrators who turn on export and import with `exportEnabled` and `enabled` under `claudeAiImport` should tell their users the same.